**Bringing back the start-of-line pause for screen readers**

Claude Code's screen reader mode has written new or changed lines straight away since version 2.1.287 (October 1, 2026), with no preliminary pause while the cursor sits at the beginning of the line. A user who wants the earlier behavior can get the pause back by setting a variable named `CLAUDE_AX_PREPARK_MS` to 50:

```
CLAUDE_AX_PREPARK_MS=50
```